**Adding and removing parts of a workshop agent**

One way to explore an agent in anthropics/agent-sdk-workshop is to change what it is built from and observe the result. Taking away a tool category shows what stops working without it, while bringing in a sub-agent tests whether a particular aspect of the agent gets better. The repository's agent README template suggests both trials, leaving the author to name the sub-agent, the tool category and the aspect to watch. They are listed under the subheading "Component selection".